**When your code, not the platform, moves a refused request**

Some developers handle a Claude refusal themselves: their code notices the decline, resends the request to another model, and carries on the rest of the conversation with that other model. The last part is easy to skip, yet the conversation is meant to stay where the answer came from. The resent request is validated like any other, so model-dependent settings such as `output_config.effort` need checking against the new model. On Claude Platform this pattern is called retrying a refused request on another model.